After a merger, two bakery chains share one Python ordering assistant, but one chain buys its cloud services from Google and the other from Microsoft. The developer porting the code needs the right class and install command for each route to Claude.

The Anthropic Python SDK pairs every provider with a client class and a pip extra:

- Microsoft Foundry: `AnthropicFoundry`, no extra needed
- Claude Models on Google Cloud (Google managed): `AnthropicVertex`, `anthropic[vertex]`
- Claude Models on Google Cloud (Anthropic managed): `AnthropicGoogleCloud` (beta), `anthropic[google_cloud]`
- Claude Platform on AWS: `AnthropicAWS` (beta), `anthropic[aws]`
- Amazon Bedrock: `AnthropicBedrockMantle` or `AnthropicBedrock`, both with `anthropic[bedrock]`

The Microsoft side uses `AnthropicFoundry` straight away. The Google side first has to confirm who manages its offering. If Google manages it, the install command is:

```bash
pip install "anthropic[vertex]"
```